A bike-rental shop's dashboard sends ride logs to Claude, which writes a script, saves a few half-finished tables and prints the busiest hours. The developer searches the shop's own server for those leftover tables, finds nothing, and wonders where they went and how long they last.

They were never on the shop's machine. The Claude API's code execution tool runs code server-side, in sandbox containers. Data in a container is retained for up to 30 days, and that period covers everything processed inside the container environment: the uploaded ride logs, execution artifacts such as the script and the intermediate tables, and the outputs.

One category follows a different rule. Files that code execution creates in the Files API, Claude Platform's service for uploading and downloading files, persist until the developer deletes them. They can be fetched with `GET /v1/files/{file_id}/content`.